**We deploy on more than one cloud. Where can a Managed Agents agent use MCP servers, and is any platform the odd one out?**

The MCP connector, which attaches Model Context Protocol servers to Claude Managed Agents, is offered on four platforms and is in beta on all of them: the Claude API, Amazon Bedrock, Claude Platform on AWS, and Claude Models on Google Cloud (Anthropic managed).

Amazon Bedrock is the one to plan for separately. There, AgentCore Gateways are used in place of server URLs, and the default permission policy for MCP tools differs from the `always_ask` default, which requires user approval before each tool call. Review the Bedrock-specific guidance for Managed Agents before reusing a URL-based configuration there.